Claude Tag keeps a record of the work Claude does in Slack, and that record is stored on Anthropic's side, apart from the Slack workspace. It is one of two copies. The other copy is the content in Slack itself: messages, canvases, files, bookmarks, and pins, which follow the workspace's own retention settings. Deleting the Claude-side record leaves that Slack content in place. Once the Claude app is uninstalled, Anthropic can't remove it at all, so it has to be deleted in Slack.